Weeks of empirical vaccine target selection can be reduced to a single workflow, according to Basecamp Research. The company makes this claim for a research-use-only capability that estimates how likely a protein-coding antigen is to trigger an immune response, which allows vaccine targets to be prioritised. Claude accesses it through the EDEN by Basecamp Research connector, where it goes by the name EDEN-Immunogenicity.